**Middleware and streamed tool input: which Vertex SDK versions?**

I maintain a TypeScript service that streams Claude responses with tool calls over Google Vertex. I need the minimum version with middleware support, and I heard that the handling of incomplete tool arguments during streaming changed at some point.

**Answer:** Those were two consecutive releases of the Anthropic TypeScript Vertex SDK in June 2026. Version 0.17.0 (2026-06-05) added client support for middleware, so that is your minimum. Version 0.18.0 (2026-06-18) changed streaming so that partial tool JSON input, meaning tool input that has only partly arrived, is parsed lazily. Upgrading to 0.18.0 covers both. Version 0.17.0 also marked Claude Opus 4.1 as deprecated.